Where does the app's client secret go? The builder of a volunteer-scheduling tool has a Slack client ID, a secret, a refresh token and a token URL left over after filling in the access token. In Claude Managed Agents (beta), all of them belong in the `refresh` block of an `mcp_oauth` credential, the OAuth login that a vault stores for an MCP tool server. The block holds `token_endpoint`, `client_id`, `scope`, `refresh_token` and `token_endpoint_auth`. The secret is nested one level deeper, inside `token_endpoint_auth`, beside a `type` such as `client_secret_post`.

```php
$refresh = [
    'token_endpoint' => 'https://slack.com/api/oauth.v2.access',
    'client_id' => '1234567890.0987654321',
    'scope' => 'channels:read chat:write',
    'refresh_token' => 'xoxe-1-...',
    'token_endpoint_auth' => [
        'type' => 'client_secret_post',
        'client_secret' => 'abc123...',
    ],
];
```

With the Anthropic PHP SDK, this array is the value of the `refresh` key in the `auth` argument of `$client->beta->vaults->credentials->create`.